**How to prepare a terminal for Claude Managed Agents, following the launch-your-agent skill**

Anthropic's launch-your-agent skill for Claude Code gives Claude these setup steps.

1. Look for `ANTHROPIC_API_KEY` in the shell environment. If it is set, skip asking for it and copy it into `.env` without printing it.
2. If it is missing, create `./my-agent/.env` with the Write tool, since a shell `> .env` redirect is typically permission-blocked. Run `chmod 600` on it, add it to `.gitignore`, and have the founder paste the key in through the file's absolute path. The one hard rule is that the key never lands in the chat or an exported transcript; if it does, the founder is told to rotate it.
3. When the founder creates a key at platform.claude.com under API keys, have them note its workspace. Everything the key creates lands in that workspace, and the Console displays only the workspace currently selected.
4. Load the key and define the base URL and headers.

```bash
set -a; source .env; set +a
BASE=https://api.anthropic.com/v1
H=(-H "x-api-key: $ANTHROPIC_API_KEY" -H "anthropic-version: 2023-06-01" \
   -H "anthropic-beta: managed-agents-2026-04-01" -H "content-type: application/json")
```

5. Write each returned id to `IDS.env` at once and load it with `set -a; source IDS.env; set +a`, so child processes see the variables. Each launch step reads this file first and skips objects that already exist, so re-running a failed step creates no duplicates.
6. Capture responses with `-o /tmp/resp.json -w '%{http_code}\n'` for readable errors, and parse them with Python. Session payloads contain the agent's `system` prompt with literal newlines and control characters, which jq rejects.

```bash
python3 -c "import json,sys; d=json.JSONDecoder(strict=False).decode(open('/tmp/resp.json').read()); print(d['id'])"
```